**Keeping the rubric attached from week to week**

When interview debriefs come around weekly, the candidates and their scorecards change, while the competency rubric and the instructions for the brief are needed again on each run. In Claude Cowork those materials can stay attached to the work. The way to do it is to take the folder for the role being hired and create a Cowork project from it.